**`mode` on a fallback credit retry: failed token checks**

`mode` selects how the Claude API handles a fallback credit retry whose token doesn't pass its checks. Fallback credit is a beta in which a refusal returns a token that lets another model take the request without the conversation being cached at cost twice. With `strict`, a failed check produces a 400 error and nothing is billed. With `best_effort`, the same failure doesn't stop the request, and the retry is served at the normal price.